`max_items` is an optional Number argument of the `anthropic_beta_memory_stores` data source in the Anthropic Terraform provider. It sets the maximum number of items, meaning memory stores, that the data source fetches. Leaving it unset fetches all items, and so does setting it to 0. The example below fetches at most 10.

```hcl
data "anthropic_beta_memory_stores" "capped" {
  max_items = 10
}
```